A car rental chatbot has Claude call a reservation tool and, separately, return a trip summary as JSON. When a schema with `oneOf` is refused for the summary, the developer considers moving it into a tool definition, hoping the rules are looser there.

They aren't. Structured outputs on the Claude API come in two forms: JSON outputs, where a schema shapes Claude's response, and strict tool use, where a tool is marked `strict: true`. Both use the same grammar pipeline and accept the same limited form of standard JSON Schema. A feature such as `oneOf`, `not` or `minimum` returns a 400 error on either path, and the fix, such as switching to `anyOf`, is the same on both. If the bot also runs on Claude 5.5 or earlier models, expect some rules and limits to differ there.